**Q: Someone at a conference told me Hebbia is built on Claude and that a big chunk of the largest asset managers use it. Does that check out?**

It matches Anthropic's account. Anthropic's guide to Claude for the financial industry summarizes a case study titled "Hebbia helps knowledge workers save thousands of hours with Claude." The summary describes Hebbia as an AI platform for knowledge work that is built on Claude. On customers, it says Hebbia serves over a third of the top 50 asset managers, along with Tier 1 investment banks and law firms. Both the customer figure and the claim of thousands of hours saved for knowledge workers come from Anthropic's listing of the case study.